**Bradley Axen on AI's biggest impact at Block**

Bradley Axen, Head of AI Capabilities at Block, said in an October 2026 interview with Anthropic that the biggest impact of AI on Block's work was on "how we build things." He dated the beginning of the change to 2025 and to tools like Claude Code, which at that time required a lot more manual intervention. As models became more intelligent, he said, design and engineering work moved toward designing code migrations, reviewing agent behavior and building more customer-facing features.